Forty minutes into a memory consolidation job for a recipe-planning assistant, the developer sees only a token counter climbing and wonders what the job is actually doing. The job is a dream, the Claude Managed Agents research-preview feature that reorganizes a memory store using past session transcripts, and it can be observed directly.

A dream's pipeline executes inside an underlying session. The `session_id` field is `null` in the creation response, and once the dream is `running` it identifies that session. Streaming the session's events reveals, in real time, what the dream reads and writes.

Missing the live run loses nothing. When the dream becomes `completed`, `failed` or `canceled`, its session gets archived rather than deleted, so the developer can go through the transcript the next morning.